# Graceful Degradation in Chained Zoom API Calls

The partner-built Zoom plugin for Claude, kept in the GitHub repository anthropics/knowledge-work-plugins, includes an authorization-patterns reference for developers building Zoom integrations. One of its patterns, graceful degradation, deals with partial permissions: an OAuth access token that carries the scopes (named permissions such as `meeting:read`) for some calls in a chain but not for others. The pattern is an example of how a developer can structure authorization logic in their own backend. It is not one of Zoom's internal authorization mechanisms.

## Describing a chain

A chain is an array of operation objects, each with four members:

- `name`, a label for the step
- `required`, a boolean that says whether the chain depends on the step
- `requiredScopes`, an array of scope strings
- `execute(token, previousResults)`, an async function that does the work

## Checking each step

The function `executeWithDegradation(operations, accessToken)` begins by fetching token info and splitting its `scope` string on spaces:

```javascript
const tokenInfo = await getTokenInfo(accessToken);
const tokenScopes = tokenInfo.scope.split(' ');
```

It then takes the operations one at a time and tests each against that list:

```javascript
const hasPermission = op.requiredScopes.every(
  scope => tokenScopes.includes(scope)
);
```

Because the test uses `every`, holding some of an operation's scopes is not enough. The operation counts as permitted only when the token holds all of them.

## Recording results

A permitted operation runs, and its output joins a shared array:

```javascript
const result = await op.execute(accessToken, results);
results.push({ name: op.name, success: true, data: result });
```

That same `results` array is passed to each later `execute` call, which is how a step reads the data that an earlier step produced. When an operation is not permitted, its `required` flag decides whether the chain fails or the step is skipped.